`availableModels`, Claude Code's model allowlist, is evaluated against the Anthropic model ID and not against the value a `modelOverrides` entry maps it to. The two settings therefore work together. If `modelOverrides` sends `claude-opus-4-7` and `claude-opus-4-6` to Amazon Bedrock inference profile ARNs, an allowlist entry of `"opus"` keeps matching those Opus versions, because the check looks at the Anthropic IDs and not at the ARNs.